**Q: Can I get only restricted or banned user profiles from the Claude API, or do I filter client-side?**

The server can filter for you. The beta List User Profiles endpoint, `GET /v1/user_profiles`, takes an optional query parameter `enforcement_status[]` and returns only profiles whose `enforcement_status` matches a value you give. The allowed values are `unrestricted`, `pending`, `restricted` and `banned`. Repeat the parameter to match any of several:

```
GET /v1/user_profiles?enforcement_status[]=restricted&enforcement_status[]=banned
```

The filter is rejected with `invalid_request_error` under the `user-profiles-2026-09-04` and earlier beta headers. Filtered pages can also be short or empty while more results remain, so keep paging until `next_page` is `null`.